A product manager who finishes reading a legal review should be left with no doubt about what must be done before shipping. That outcome is the stated aim of one skill in Anthropic's claude-for-legal repository on GitHub. To reach it, the skill checks a launch against every category in the team's own framework, weighs the findings by the company's risk calibration, and writes them up as a memo in house format. This is launch-review, part of the product-legal plugin.